Tracing a pull request back to the Claude Code session that created it requires only the PR's URL as of version 2.1.122. Links from Bitbucket, GitLab, GitHub and GitHub Enterprise are all covered. The user copies the URL and pastes it into the search box of the `/resume` command, which then locates the originating session.